**Q: Every developer's Claude Code requests began failing with `401` from the upstream provider. How should credential rotation work with an LLM gateway?**

All requests failing with an upstream `401` is the symptom of credentials that have expired or need rotation. Two kinds exist. The provider credential, which the gateway uses to forward requests, should be rotated on its own schedule. Developer keys rotate at the gateway.

An `apiKeyHelper` handles per-developer rotation without redistributing settings. It's a command named in the managed settings file that authenticates to your secrets store as the local developer, so each machine receives its own key:

```json
{
  "env": {
    "ANTHROPIC_BASE_URL": "https://llm-gateway.example.com"
  },
  "apiKeyHelper": "/usr/local/bin/get-gateway-key"
}
```